The state-handle pattern in SEP-2567, a Model Context Protocol (MCP) proposal created on 2026-03-11, replaces session-scoped state with an ID that a tool returns. In its shopping example, the server stops tying the cart to the session and exposes a tool, `create_basket()`, which returns a `basket_id`. Later tool calls receive that ID as an argument:

```
create_basket()
add_item(basket_id, ...)
```

The `basket_id` passed to `add_item` is the value that `create_basket()` returned.